After an administrator trimmed the company's model list, a site reliability engineer named Jonas saw Claude's API calls in Slack start getting blocked, including in the scheduled morning check. None of his channels were set to the model that had been switched off, which was Claude Sonnet 5.

Claude Tag depends on that model anyway. In channel sessions and routines (scheduled work), a permission checker reviews each action Claude is about to take, and the checker runs on Claude Sonnet 5. While Claude Sonnet 5 is off, the checker blocks actions it would otherwise allow, such as API calls, unless an auto mode allow rule (a pre-approved action for a scope) names them.

On the Enterprise plan, the fix is to keep Claude Sonnet 5 turned on under **Model access** on the **Models** page at `claude.ai/admin-settings/models`, even when no scope's **Model** setting names it.